**Q: Is there a simple mental model for which Claude API calls break inside a `limited` sandbox? Right now it looks random to me.**

Sort them by who owns the key. In Claude Managed Agents (beta, header `managed-agents-2026-04-01`), the Claude API calls that fail from a `limited` cloud sandbox come in two groups. The first group fails with a key from any organization, including the session's own: creating agents or sending session events are examples. The second group fails only when the key belongs to an organization other than the session's, such as Models API requests or reads of agents. Most of these errors arrive in stages from December 14, 2026. Don't treat the published lists as exhaustive, because the API rejects some calls that they don't name.